`verify(&body, &headers)` on `client.beta().webhooks()` is how the Claude Rust SDK verifies webhooks from Managed Agents. It is a beta method: like the other Managed Agents methods, it is reached through `client.beta()`. Both arguments come from the incoming HTTP delivery. `body` is the raw request body, and `headers` are that request's headers.

```rust
let event = client.beta().webhooks().verify(&body, &headers)?;
```

Among the cloud platforms' clients in the crate, only `platforms::aws` and `platforms::google_cloud` have the Managed Agents methods.